**Questions and answers: usage and credits for custom Claude for Android widgets**

These answers apply to home screen widgets that Claude makes in a chat on Android, which are in beta on the Pro, Max, and Ultra plans.

*What counts toward my plan's usage limits?*
Making a widget counts, and so does changing one. Every answer a widget gets from Claude counts too, as do the safety checks Claude can run on what a widget sends out, including checks between your taps.

*Is there a cap on how often a widget calls Claude?*
Yes. A widget can ask Claude 30 times a day, counted for each widget on each device. Beyond that it displays "Daily limit reached."

*What happens when I pass my plan's limit?*
That depends on whether usage credits are on. If they are, new widgets, changes, answers, task runs, and safety checks spend them.

*Can credits be spent while I'm not using the app?*
They can, since this happens even while the Claude app is closed. If you turned on auto-reload, it can buy more credits.

*How do I stop the spending?*
Either turn off usage credits, or open the widget's page in the Claude app and delete the widget. Deleting the widget usually stops its scheduled task as well. When it doesn't, delete the task under Scheduled.

*What does a widget show if I have no credits?*
One that asks Claude says "Usage limit reached."

*I added credits, so why is that message still there?*
The notice can remain for 30 minutes or more after credits are added.